To run one Claude Code session without your claude.ai connectors, you can use an environment variable instead of editing a settings file. Off always wins between the two controls: the variable cannot restore connectors that `disableClaudeAiConnectors` has disabled, and a `false` for that setting cannot restore connectors that the variable has disabled. The variable is `ENABLE_CLAUDEAI_MCP_SERVERS`, and the value that turns connectors off is `false`.